**`npm run build` denied, or `cd … && grep` prompting, in Claude Code 2.1.259**

On Claude Code 2.1.259, `npm run build` was denied in all modes when a `Read(./**/build/**)` deny rule was in place, and `cd … && grep` asked for permission even under auto mode. Both symptoms came from a change in that version that checked Bash arguments against `Read()` deny rules. Version 2.1.260, dated September 3, 2026, took the change back out.